**CloudBees Unify and its connector for AI agents**

CloudBees Unify is a DevSecOps platform. Its marketplace listing describes it as a platform "for building, releasing, and securing software." The CloudBees Unify MCP Server is the connector that links AI agents to this platform. It appears on the Claude marketplace with an "Add to Claude" link, and its one-line summary names four areas: feature flags, CI/CD, release orchestration, and security.

According to the listing, the connector gives an agent direct access to CloudBees Unify. Five kinds of activity are described:

1. Inspecting components and environments.
2. Running workflows and troubleshooting them.
3. Managing feature flags and their targeting.
4. Orchestrating releases.
5. Reviewing security findings and policy results.

These activities follow the platform's three purposes. Workflows relate to building software, release orchestration relates to releasing it, and security findings and policy results relate to securing it. The verbs differ by area: the agent runs workflows, manages flags, and orchestrates releases, while it inspects components and environments and reviews security findings and policy results.

Authentication reuses what CloudBees Unify already has. An agent working through the CloudBees Unify MCP Server authenticates with the same sign-in that is used for the CloudBees Unify web interface, so one sign-in serves both the browser and the agent.